Weeks to months is how long it takes to qualify an alternate supplier, according to a chain skill in Anthropic's Claude for Manufacturing plugin, which says it does nothing to reduce that time. The benefit it claims comes from beginning sooner. A part with a single qualified supplier halts production once that supplier develops a quality problem, which makes a second supplier a form of insurance. This argument belongs to `supplier-escape-to-alternate-source`.